Paid latency levers are the changes to a Claude API application that may shorten a wait but add cost. The group includes eight options: fast mode, pre-warming, a longer cache duration, keep-alives, hedged requests, concurrent subagents, a larger model and a higher effort level. In the `/claude-api latency-optimize` workflow, a lever of this kind is checked against the user's limit on cost per task when it is about to be measured.